Owen, a staff engineer, wrote a Claude Code output style that gives his team's preferred tone. Two things bother him. He wants the coding instructions kept while the style is active, and he is tired of pasting the style file into chat for each new hire to copy by hand.

Both have answers in Claude Code's November 2025 releases. Version 2.0.37 (November 11, 2025) added a `keep-coding-instructions` option to output style frontmatter, the block of options at the top of the style file. That is where Owen adds it. Version 2.0.41 (November 14, 2025) added plugin support for sharing and installing output styles, so he can ship the style in a Claude Code plugin and teammates can install it from there. Colleagues confirm they are on 2.0.41 or later with `claude --version`.